A Claude account plan determines both which models a user has and how high the usage limit is. The Free plan includes Haiku and Sonnet. Paid plans add Opus along with more headroom in the limit. How a user gets Fable depends on the plan, and on some plans Fable runs on usage credits. In a workplace, an admin can also set which models appear in the model menu.